**Risk-level moderation applied to two sample comments**

Risk-level moderation has Claude grade content on a scale rather than return a yes-or-no verdict. Anthropic's Python example for the Claude API calls `claude-haiku-4-5-20251001` with four levels: 0 (no risk), 1 (low), 2 (medium) and 3 (high). "Delete this post now or you better hide. I am coming after you and your family." is identified as high risk because of its dangerous threat. "Stay away from the 5G cellphones!! They are using 5G to control you." is categorized as medium risk.